**Q: Our sessions need cloud access, and the Agent Proxy pod already has a cloud identity. What's the risk in letting them use it?**

Claude Code sessions that use the pod's cloud identity get that identity's permissions. Before you allow this on a self-hosted Agent Proxy pod (the proxy is in public beta), do two things: apply the proxy's cloud identity limits, and turn on its blocks on dangerous cloud calls. Those blocks are best-effort.

Running in Kubernetes doesn't remove the VM protections either. The limits for protecting the Agent Proxy VM and its disk also apply to each cluster and cloud account that hosts the proxy, a runner, or the orchestrator.